On a knitting-pattern site, the back end already returns Claude's reply with `new Response(stream.toReadableStream())` from the Claude TypeScript SDK. The developer writing the browser side has a response body full of bytes, and wants two things: each new piece of text for the live preview, and the whole message at the end for a "save pattern" button.

`MessageStream` is the SDK class that turns a relayed stream back into a stream object. Its import path is `@anthropic-ai/sdk/lib/MessageStream`:

```typescript
import { MessageStream } from "@anthropic-ai/sdk/lib/MessageStream";

const stream = MessageStream.fromReadableStream(res.body!);
let pattern = "";
stream.on("text", (delta) => {
  pattern += delta;
});
const message = await stream.finalMessage();
```

`.on("text")` delivers just the new string each time, and `finalMessage()` returns the complete message. No API key is involved in the browser. The relayed stream holds all events, thinking and tool calls too, so a server that must hide those should send only the text.